**Choosing `pollIntervalMs` for an MCP task**

`pollIntervalMs` is the number of milliseconds that a Model Context Protocol (MCP) server asks Claude Code to wait between `tasks/get` status checks on a task. The right value depends on the job's length. For work that takes longer than a minute, a value from 10000 to 30000 reduces the number of status checks the server has to answer. For anything shorter, 2000 is the value to send, because Claude then gets the result sooner.

```json
{ "pollIntervalMs": 10000 }
```